Staff at a civil-engineering consultancy use claude.ai under Claude Enterprise. An internal-tools developer is asked for a monthly spending summary, finds a blog snippet that calls `/v1/organizations/cost_report`, and prepares to paste it in.

The snippet targets the legacy Usage and Cost API, which Claude Enterprise organizations cannot use. Their usage and cost data is reached with a different credential, the Analytics API key, and that key opens two routes:

- the Usage and Cost Analytics API, which is in beta
- the cost and usage endpoints of the Claude Enterprise Analytics API, which are legacy

The consultancy's developer drops the snippet, obtains an Analytics API key, and writes the summary against the Usage and Cost Analytics API, since the other route is marked legacy.